`max_tokens` caps a Claude API request's total output, thinking and response text combined. It is `maxTokens` in the Java and PHP SDKs and `MaxTokens` in C# and Go. With adaptive thinking, where Claude 4.6 and later models and Claude Mythos Preview determine how much to think, the value has to leave room for both parts. If a response ends with `stop_reason: "max_tokens"`, raise the limit or lower the effort level.